# Troubleshooting: the Claude Code context window fills up

**Symptom.** The main conversation in Claude Code is running short of context.

**Cause 1: side tasks run in the main conversation.** A search across the codebase or a read through dozens of files leaves all of that output behind. Route such work to a subagent, an isolated worker with its own context that runs separately and returns only a summary. This is the intended use when you need context isolation, when the window is getting full, or when the intermediate steps do not need to remain visible.

**Cause 2: a skill was expected to isolate the work.** A skill is reusable instructions, knowledge, or a workflow, and its benefit is sharing content across contexts. Loading one adds to the main window. The separate window, with its own input and output tokens, is what a subagent provides. Keep skills for reference material and invocable workflows, and give file-heavy, parallel, or specialized work to subagents.

**Cause 3: CLAUDE.md has grown too long.** This file of project instructions loads in every session. Check it against the rule of thumb of staying under 200 lines. Reference content can move to skills, which are task-specific and load when invoked or relevant, and other material can be split into `.claude/rules/` files.

**Cause 4: narrow guidelines load everywhere.** A file in `.claude/rules/` loads either every session or when matching files are opened. Add `paths` frontmatter to language-specific or directory-specific rules so that they load only while Claude works with matching files. That saves context and leaves CLAUDE.md for core conventions that apply to the whole project.